**What's the command sequence for an `org:admin` sign-in with the `ant` CLI, and is it safe to run in my everyday terminal?**

Use a shell that you keep for administration. A usual sign-in works in one workspace, while an admin sign-in can make changes across your whole organization, and these commands also alter environment variables. You need the admin role and the latest version of `ant`.

```bash
ant profile list   # note the active profile (asterisk) to switch back later
unset ANTHROPIC_API_KEY

ant auth login --profile admin --admin
export ANTHROPIC_AUTH_TOKEN=$(ant auth print-credentials \
  --profile admin --access-token)
```

The login uses a separate profile named `admin`, and `--admin` adds the `org:admin` scope to the scopes that a sign-in already requests. The `export` line makes the token available for Claude Admin API calls from that shell. The `admin` profile also becomes the active one in your other shells.